**Exporting who, when and why for each attestation**

An export of Claude Compliance API Security posture attestations can rely on the time, `attested_at` (RFC 3339, UTC), but must allow for blanks elsewhere, `state` included. In this Python snippet, `att` is one non-null attestation object:

```python
who = att["attested_by"]["user_id"] if att["attested_by"] else None
row = (att["attested_at"], who, att["comment"])
```

The note, up to 2,000 characters, is blank if none exists or the top-level `comments_status` is anything but `available`. The person is blank for a key lacking both `read:compliance_user_data` and `read:org_audit`, for an account deleted or undergoing deletion, or where the endpoint returns no attester for the organization. Otherwise `attested_by` is a `user_actor` with a `user_` ID.